`MCP_TIMEOUT` and `MCP_TOOL_TIMEOUT` look alike but govern different phases in Claude Code. `MCP_TIMEOUT` limits MCP server startup and defaults to 30000 milliseconds, or 30 seconds. `MCP_TOOL_TIMEOUT` limits MCP tool execution and defaults to 100000000 milliseconds, about 28 hours. Both environment variables take milliseconds. The settings below allow one minute for startup and ten minutes for tool execution.

```json
{
  "env": {
    "MCP_TIMEOUT": "60000",
    "MCP_TOOL_TIMEOUT": "600000"
  }
}
```